An email-marketing tool shows a feed of edits to each agent session's settings. To build an entry, the developer saves a copy before every edit, compares it with a copy taken afterward, and stamps the entry "now in effect."

Claude Managed Agents (beta) makes the comparison unnecessary. When a session update request changes at least one field, the session emits `session.updated`, and the event includes only the fields that changed. Those fields are the feed entry. A field missing from the event was simply not changed, since the event is not a full copy of the session.

The event is tied to a real change, so saving a form with identical values gives the feed nothing to list.

The stamp needs rewording. Updates apply on the next turn, so "applies from the next turn" is the accurate label.